**What kind of job is the Agent SDK scheduled reviewer recipe actually meant for? I'm thinking of a recurring check for stale docs.**

That's one of the intended uses. The Claude Cookbook recipe "Build a scheduled repository reviewer" fits a recurring review that remembers its previous pass, and a docs-freshness sweep or a dependency audit are typical cases. The other condition is that you want to run the scheduler and the review environment yourself. You supply those, while Claude Code provides the read tools, the permission rules and the resumable sessions. If you'd rather not operate that infrastructure, Claude Code routines or Managed Agents may suit you better.